**Gate 3 and its neighbours in the rfq-to-quote chain**

The rfq-to-quote skill of the Claude for Manufacturing plugin pauses at approval gates where an estimator decides. Gate 2 confirms bid or no-bid. Gate 3, at step 8, confirms the design produced by step 7, the design step, before a line is priced.

Two earlier events can halt the chain short of Gate 3. A hard disqualifier at step 3 stops it before step 4, although the inquiry remains open and the estimator may override. A decline at Gate 2 causes `quote-build` to block, and reopening the job counts as a new decision, not a quote.

Gate 3 applies even where no model exists. A repeat part with a current routing gets no model, yet it still stops there, because the routing or the drawing may have changed since the last job. A routing that belongs only to an earlier revision is superseded: step 7 proceeds as if there were none, and the old routing is displayed but never priced. When Autodesk Fusion is absent, the estimator can confirm a hand-entered feature list, prefilled from the drawing, with cited rows and `origin: hand_entered`. Lacking that list, step 7 is skipped and the hours ladder, the ranked set of bases for hours, starts after Gate 3 at the rung available, down to first principles, labelled. The chain completes, and the internal sheet reads "Fusion not connected — no model built".

Declining the model at Gate 3 rules out geometry-derived hours. Either the model is corrected and re-confirmed, or the operation list is confirmed from the remaining rungs; pricing follows.

A yes is tied to one drawing revision. A new revision re-runs step 7 for the lines touched, with a new model, geometry estimate and Gate 3, and that confirmation drives hours and price.